Every Claude model falls under the warning about when to run tool calls in the guidance for `strict: true` tools on the Claude API. Someone working with Claude Fable 5.2, Claude Mythos Preview or another 5.5-or-earlier model should follow it. Two parts of that Strict tool use guide are otherwise written for later models alone: "Streaming strict tool calls" and "When a call doesn't match".